League, a 12-year-old regulated healthcare company, went company-wide on Claude Enterprise in under a quarter, according to Anthropic's customer Q&A with the company. The same Q&A puts League's Claude adoption at 98%. That figure stood at 80% when the company-wide rollout began. League builds software for health plans and providers in North America.